**How far back can the Claude Enterprise per-user token report go?**

Two limits apply to `starting_at`, the required query parameter of the legacy Claude API endpoint `GET /v1/organizations/analytics/user_usage_report`. The value can't be earlier than 2026-01-01T00:00:00Z. On the first page of results, it must also fall on a UTC day no more than 456 days before the current UTC day. Your start must satisfy both.

Send `starting_at` as a timezone-aware RFC 3339 date-time. It marks the start of the range and is inclusive.

```
GET /v1/organizations/analytics/user_usage_report?starting_at=2026-02-01T00:00:00Z
```